**I copied our organization's UUID carefully, yet the Compliance API security posture call returns 404. Doesn't a 404 mean the organization doesn't exist?**

Not necessarily. On `GET /v1/compliance/organizations/{organization_id}/security_posture`, a nonexistent organization is only one of three reasons for a 404. The status comes back when `organization_id` names no organization, when it names an organization that your API key cannot read, or when it names an organization whose security controls are not available. With a correct UUID, the remaining explanations are your key's access to that organization and the availability of its controls.

Rate limiting has a separate status code. A request that goes over a rate limit on this endpoint returns 429.